**`order_by` and `order` in the Claude for Government Analytics API**

`order_by` chooses what the Analytics API (beta) sorts rows by. On `/usage` it accepts `total_tokens` (the default), `output_tokens`, `uncached_input_tokens`, or `requests`. On `/cost` it accepts `amount`. Both paths accept `time`, which takes effect only together with `time_bucket_width`. `order` sets the direction: `desc` by default, or `asc`. Rows in date order need both settings:

```
time_bucket_width=1d&order_by=time&order=asc
```